**Trusted publishing setup for `claude-agent-sdk`**

The `claude-agent-sdk` project on PyPI trusts `build-and-publish.yml`, the reusable workflow whose `publish` job does the upload, in the `production` environment. PyPI checks the workflow that runs the upload job, not the one that called it, so `publish.yml` and `auto-release.yml` need no entry of their own. Three changes in the Claude Agent SDK for Python repository require a matching change on PyPI: renaming `build-and-publish.yml`, moving the upload to another workflow, or moving it out of the `production` environment.